Managing context is the reason Claude Code offers four alternatives to simply sending the next message. A user can go back to an earlier message with `/rewind` or Esc Esc, begin a new session with `/clear` and usually a distilled brief, compact the session into a summary and carry on, or hand the next piece of work to a subagent, an agent with a clean context whose result alone is pulled back in. Together with continuing, which is the most natural choice, these make five paths. Anthropic's April 15, 2026 session management guide therefore describes every turn as a branching point.